Most calls in a genealogy app are short name-variant lookups, but one turns a whole family tree into a narrative with Claude. The developer keeps a growing dictionary of differently configured clients and wonders whether waiting time and repeat attempts can be tuned more simply.

The Anthropic Python SDK offers two levels for `timeout` and `max_retries`. Values given to the constructor become the client's own settings. Values given to `with_options()` override them for a single call and do not mutate the client, so later lookups keep the original configuration.

```python
import anthropic

client = anthropic.Anthropic(timeout=20.0)

client.with_options(timeout=120.0, max_retries=1).messages.create(
    model="claude-opus-5-6",
    max_tokens=1024,
    messages=[{"role": "user", "content": "Write this family's story."}],
)
```

With neither level set, a Claude API request gets 10 minutes and 2 retries.